The dcf-model skill, part of the model-builder plugin in Anthropic's anthropics/financial-services GitHub repository, builds discounted cash flow (DCF) valuation models in Excel and switches scenarios through a single case selector cell. In its example that cell is `$B$6`, where 1 means Bear, 2 means Base and 3 means Bull. A consolidation column, typically the next column to the right of the scenario blocks, holds INDEX formulas that read the selector and pull values from the chosen block. For first-year growth, the formula is:

```
=INDEX([Bear FY1 growth]:[Bull FY1 growth], 1, $B$6)
```